**Deep thought for hard bugs, quick answers for renames**

Priya builds mobile games. On some days she asks Claude Code to rename variables and wants speed and low cost. On others she hunts a timing bug and wants the model to reason at length.

The effort level setting in Claude Code covers both cases. It controls adaptive reasoning, which lets the model decide whether to think on each step and how much. Raising effort produces more thinking tokens and deeper reasoning, which suits the timing bug. Lowering effort is faster and cheaper, which suits the renames.

Priya needs a model that supports the setting. Effort works on Fable models, on Opus 4.6 and later, on Sonnet 4.6 and later, and on Haiku 5.5.